Planning a change, writing the code, reviewing it, testing it, documenting it and responding to incidents are all kinds of work that Factory says its agents can execute. The same Claude Marketplace listing claims that these agents understand codebases. Factory, an autonomous software engineering platform, calls the agents Droids, and they are powered by Claude. The listing leaves the range open, noting that the work extends to more areas than the ones it names.